**Letting scores decide which transcripts to open**

Per-case scores work as an index into the train transcripts of a Claude-powered app. Ranking cases on the target metric, contrasting weak and strong scorers, checking how metrics move together, or finding cases that have stayed flat for rounds can each surface traces worth reading; no one method is required. The reader doing this in eval hill-climbing is the analyzer subagent. It finishes with a proposed change and a brief rationale naming the traces behind it, which is stored in `vN/change.md`.